Elena, a product-minded founder who codes only occasionally, never remembers command names and would rather just say what she wants checked. The Opsera DevSecOps plugin in the Claude plugin marketplace accepts that. Alongside its slash commands, which are `/architecture-analyze`, `/security-scan`, `/compliance-audit` and `/sql-security`, it can be used through natural-language requests. Its listing suggests two to try: "analyze the architecture of this project for risks" and "audit this repo for HIPAA compliance." The first corresponds to the plugin's architecture analysis and the second to its compliance auditing. Wanting a look at her system's design, Elena types the first sentence in place of the command.